An agent can work on an attached GitHub repository, read attached files and use attached memory stores while its sandbox is allowed to reach no hosts. Claude Managed Agents (beta) produces this setup in a cloud environment whose networking mode is `limited` and whose other networking fields are unset. Blocked traffic is identifiable: requests on port 80 or 443 refused for a disallowed host come back as a 403 with the blocked host named in the response.